**Question:** Which models could use structured outputs when it first appeared? I'm sure I tried it on Haiku in November 2025 and got nowhere.

**Answer:** Haiku wasn't included then. The structured outputs beta of November 14, 2025 was available for Claude Sonnet 4.5 and Claude Opus 4.1, switched on with the beta header `structured-outputs-2025-11-13`. It guaranteed schema conformance in two forms: JSON outputs for structured data responses, and strict tool use for validated tool inputs. Claude Haiku 4.5 support followed on December 4, 2025. On January 29, 2026, structured outputs left beta on the Claude API for Claude Sonnet 4.5, Claude Opus 4.5 and Claude Haiku 4.5, with no beta header required, while remaining in beta on Amazon Bedrock and Microsoft Foundry.